The beta status of Claude Managed Agents webhooks is the same for all models. Webhooks send an event `type` and `id` to a subscribed endpoint when something major happens, such as a session reaching its budget and pausing. They are in beta with `claude-fable-5-2`, in beta with `claude-haiku-4-5-20251001`, and in beta with every other supported model.